**Q: I took it for granted that user profiles only work with a direct Claude API account. We use Claude via a cloud platform, so are we left out?**

You aren't. User profiles, which let Anthropic tell apart the traffic of each end customer (a customer who uses Claude through your product or platform), can also be used when you access Claude through a cloud platform. That case has its own setup guidance, titled "Use user profiles on a cloud platform," and it is where you should start. One caution applies to zero data retention (ZDR): if you plan to offer ZDR to your end customers there, first ask your account team whether you can.